The four decision states on an Enterprise Frontier Safeguards (EFS, in beta) application page in Anthropic's Verification Portal each carry a distinct meaning:

- **Approved**, with **Finish setup**: the company proceeds to setup.
- **You're approved**, with **Set up organizations**: the EFS terms aren't open to the company.
- **Setup isn't open for this organization yet**: the company is approved, but this organization can't accept the terms.
- **Not eligible yet**: Anthropic didn't approve the application, or the approval ended.